**Decision guide: which part of Mailopoly fits the need**

The Mailopoly plugin in the Claude marketplace has several named parts and features. This guide matches a need to the relevant one, following what the plugin's listing claims.

**The user wants to get signed in.** The relevant component is `connect-mailopoly`. It signs the user in to Mailopoly so that Mailopoly's email tools work. Its description says to use it when the user asks to connect, sign in to, log in to or set up Mailopoly.

**Someone asks what the plugin contains or where it connects.** Two components are included. One is `connect-mailopoly`, and the other is a connection named Mailopoly, which connects to `fastapi.prod.aws.mailopoly.com`.

**The assistant should reach messages outside email.** The deciding question is whether business channels have been added to the user's plan. If they have, the listing says that Mailopoly's single connection also covers messages on Slack, Teams, WhatsApp, Instagram, Messenger, TikTok and X. A user who wants WhatsApp or Teams messages covered should therefore check the plan first, because the listing makes that coverage conditional on business channels.

**The assistant should contact the user.** The relevant feature is the Mailopoly Switchboard, described in the listing as the place where a user's agents meet. Through it, the listing says, an assistant can send the user a message in two places, the inbox and the phone. When an assistant needs the user's input, the listing says the Switchboard lets it ask a question and wait for the answer.